**While testing `launch-your-agent` I hit a missing instruction. My understanding is that I fix the repo copy first and sync the installed one afterwards. Is that the process, and where do my notes go?**

That's the process. The CLAUDE.md in the anthropics/launch-your-agent repository says to log every friction point or missing instruction during a test. Fixes to the Claude Code skill's SKILL.md and its references are made in the repo copy, which is the source of truth, and that copy is then re-synced to `~/.claude/skills/`. Your notes don't belong in CLAUDE.md. Test-run logs and outstanding follow-ups are kept in `CLAUDE.local.md`, which is untracked.